A bookkeeper setting things up for her brother's bakery sees a short word saved in his settings and wants to know which answers were possible and what each one means.

She is looking at the `Output preference` line in Anthropic's Small Business plugin, which records how the owner wants documents such as proposals and job posts delivered. The owner is asked a multiple-choice question with six options, and each maps to one stored value:

- `visual artifacts`: a styled page here, as an HTML artifact
- `docx`: Word documents
- `md`: plain markdown or text files
- `notion`: Notion pages
- `canva`: Canva Docs
- `best for skill`: "whichever fits the moment"

So if the bakery's line reads `md`, her brother picked plain markdown or text files. The line is part of the `## Business context` block, and the list comes from the plugin's `shared/document-format.md`.